Fatima triages bug reports for an open source project and has GitHub connected to Claude Code through an MCP server. Her script saves an approval for reading issues, yet the saved approval never applies. She had filled in a specifier on the rule, copying the pattern she uses for shell commands.

The script is a `PermissionRequest` hook returning a permission update entry in `updatedPermissions`, where each rule is an object with `toolName` and, for a specifier, `ruleContent`. An allow rule for an MCP tool matches only when `ruleContent` is omitted. The rule `mcp__github__get_issue` therefore carries just the tool name:

```json
{
  "type": "addRules",
  "rules": [{ "toolName": "mcp__github__get_issue" }],
  "behavior": "allow",
  "destination": "userSettings"
}
```

Fatima deletes `ruleContent` from the rule object so that the allow rule can match.